**Internal authorization server: find the case before adding a connector**

Before adding a custom connector for an MCP server behind a Claude Enterprise MCP tunnel, look at its OAuth authorization server. If that server is internal to your network, or Anthropic is blocked by its source-IP allowlist, ask whether the tunnel has a route for it. Without a route, follow the OAuth sign-in setup instead of the usual connector steps. Where a route exists and split metadata hasn't been published, the replacement procedure is setting the Tunnel OAuth configuration.